The Claude Code command-line interface and Claude for Microsoft 365 were rolling out to agencies in early access, Anthropic announced on September 30, 2026. Both were offered through the same environment as Claude for Government, which is FedRAMP High authorized, and with the same administrative controls. An agency joins the early access for either product by contacting Anthropic's public sector team.